Attaching a Bundle to a group direct message, disconnecting a Slack workspace or Enterprise Grid, and applying a refused setting change to the Slack defaults are examples of changes with no route through the Claude Tag API (beta, Claude Enterprise organizations only). The API lacks them regardless of the mode's state. When the manual version is refused as well, the way forward is for an organization owner to switch off Claude Tag read-only mode before the change is made.